Ten code packages, ranging from tens to hundreds of thousands of lines of code, were migrated at Anthropic in the month before July 16, 2026. The work was done by individual developers. Anthropic reported this count in its article on large-scale code migrations with Claude Code, and it named what the developers used: the models Claude Fable 5 and Claude Opus 4.8, together with dynamic workflows.